Kwame, a platform engineer at an online retailer, spends a morning searching container registries for an official image to run Claude sessions on his cluster. His repositories need Node, a Rust compiler and a package manager.

No such image exists: Anthropic doesn't publish a pre-built runner image for Claude Code self-hosted environments. These environments, in public beta on Team and Enterprise plans, run Claude Code cloud sessions on runners that you deploy inside your network, and you build the runner image yourself.

Kwame builds his around the `claude` binary and layers in whatever toolchain his repositories need. That can include language runtimes, compilers, package managers and MCP sidecars, so his Node, Rust and package tooling all go in. He then pushes the finished image to his own registry and references it in his deployment.